The restart command returned without complaint, yet the agent server behind a pet-boarding reservation site never came back up. Its developer had just edited the outbound-traffic and tool-server parts of `compose.config.yaml`.

With Docker Compose, restarting a self-hosted Claude Managed Agents server succeeds even when the server can't start, so check its health:

```bash
docker compose restart cma-server
docker compose ps cma-server
```

If the status isn't `healthy`, two documented mistakes are worth checking. First, look for any egress gateway setting, such as `egress.allowed_hostnames` or `egress.swap_header_names`, present without `egress.gateway_enabled: true`. The egress gateway is the proxy through which sandboxes reach public hosts. Either enable it or remove those settings.

Second, read `mcp.allowed_hostnames`, the list of MCP servers the server can connect to. A host written once alone and again as `host:port` also stops startup. Keep just one form.